Restaurant managers send two sorts of request to a menu-management app: fix the wording of an existing dish, or add a new dish under a certain line. The developer keeps each menu as plain text and wants small changes that leave the rest of the file alone.

The text editor tool in the Claude API's Messages API has a command for each. After examining a file, a supported model such as `claude-opus-5-6` may send `str_replace`, which carries the old text and its replacement, or `insert`, which adds text at a specific line number. A replacement request's `input` looks like this:

```json
{
  "command": "str_replace",
  "path": "dinner.txt",
  "old_str": "Grilled samon",
  "new_str": "Grilled salmon"
}
```

`old_str` must match exactly, whitespace and indentation included. The app performs either edit itself, as the tool (`str_replace_based_edit_tool`) is client-side.